# Questions and answers: HTTP mocks in a test suite after the `anthropic` Python SDK 1.x upgrade

**My mocking library imports without error. Is it still working?**
A clean import proves nothing here. SDK 1.x sends requests through `httpx2`, the maintained fork of `httpx`. Tools that stub or record by patching `httpx`, including `respx`, `pytest-httpx` and `vcrpy`, load as before but silently stop seeing the SDK's requests. OpenTelemetry's `HTTPXClientInstrumentor` and Sentry's `httpx` integration go blind the same way, and nothing fails loudly.

**What restores them?**
Calling `httpx2.alias_httpx()` before those libraries or `httpx` get imported. It makes `import httpx` and `import httpcore` resolve to `httpx2` and `httpcore2`.

**Should I look for a `*-httpx2` edition of the tool instead?**
No. The alias is the fix. If you ever consider a package with such a name, verify that it is a real, populated release before depending on it.

**Where does the call go when pytest runs the code?**
In an early plugin, so that it executes ahead of `respx` / `pytest-httpx` and the test modules. The plugin file, `tests/_alias_httpx.py`, holds:

```python
import httpx2

httpx2.alias_httpx()
```

`pyproject.toml` loads it:

```toml
[tool.pytest.ini_options]
addopts = "-p tests._alias_httpx"
pythonpath = ["."]
```

Merge the flag into an existing `addopts` instead of overwriting it. `pytest.ini`, `setup.cfg` and `tox.ini` equivalents behave alike.

**My tests use `MockTransport`. Do they need the plugin?**
They do not. A transport-level fake such as `httpx2.Client(transport=httpx2.MockTransport(handler))`, where `handler` takes an `httpx2.Request` and returns an `httpx2.Response`, only requires changing the import from `httpx` to `httpx2`.